**Q: Some of our engineers belong to two IdP groups, each with its own Claude apps gateway policy, but only one policy seems to apply. Can I make both count?**

Yes. The default mode, `first_match`, selects only the first matching policy and merges it onto the `match: {}` catch-all. Set `policy_mode: layered` in the `managed` block of `gateway.yaml`, next to `policies`, and the gateway applies every policy that matches the user, down to the first `match: {}` policy:

```yaml
managed:
  policy_mode: layered
  policies:
    - match: { groups: [no-web] }
      cli:
        permissions: { deny: ["WebFetch"] }
    - match: { groups: [opus-users] }
      cli:
        availableModels: [opus, sonnet]
    - match: {}
      cli:
        availableModels: [sonnet]
```

Every gateway replica needs Claude Code v2.1.316 or later. Review the combinations first, because layered policies can produce looser rules than any single policy does.